# Support thread: the subdomains load, the bare domain does not

**Developer:** Our agent runs on Claude Managed Agents (beta) in a cloud environment with `limited` networking. `allowed_hosts` contains `*.example.com`, and `web_fetch` has `example.com` in `allowed_domains`. The session is created, and `blog.example.com` loads, but pages on `example.com` return nothing.

**Support engineer:** The two lists match differently. In a web tool's `allowed_domains`, `example.com` covers that domain and every subdomain. In the environment's `allowed_hosts`, `example.com` matches only itself, not even `www.example.com`, and `*.example.com` matches every subdomain while excluding `example.com`.

**Developer:** Then why was there no error? Last week we got a 400 for a mismatch.

**Support engineer:** A 400 error occurs when an enabled web tool's `allowed_domains` has an entry outside `allowed_hosts`, either at session creation or in a session update that adds such an entry. That check counts `example.com` as within `*.example.com`, so your session passes and the tool still returns nothing from the bare domain. If the agent needs the site plus all of its subdomains, put both `example.com` and `*.example.com` in `allowed_hosts`. Otherwise list exact hosts.

**Developer:** Will our deployment also return a 400 on a real mismatch?

**Support engineer:** No. A session that a deployment starts, on schedule or by a manual run, is created anyway, and the tool returns nothing from hosts outside `allowed_hosts`.

**Developer:** Could we remove the tool's list to simplify things?

**Support engineer:** Keep it. A web tool without its own list in a `limited` environment returns pages and results only from hosts in `allowed_hosts`, and with that list empty neither `web_search` nor `web_fetch` returns anything. Also note that each host you add there for a web tool becomes reachable by code in the sandbox.